A market research app has a "Stop" button for long survey analyses. Users press it, and the app immediately marks the report as complete, though the agent never wrote its conclusions.

The app runs on Claude Managed Agents (beta), and its agent starts workflow runs, which are background executions of a program that coordinates many agents. The button sends `user.interrupt`, which stops the agent's turn and ends no run. An idle caused by your own request doesn't count as evidence that the work is done. After you interrupt, count only a `session.status_idle` that comes after your next `user.message` or `user.define_outcome`.

In practice, the app sets a flag when it interrupts and clears it when it sends one of those two events. Once the flag is clear, the usual test applies: every created run has its `workflow_run.status_ended`, followed by an idle with `stop_reason` `end_turn`.